**How Anthropic describes Claude's design for healthcare**

Anthropic's healthcare solutions page for Claude makes claims about trust, domain understanding, data access and long-term commitment. These are Anthropic's own statements about Claude as a product, and the page ties them to no particular model version.

On trust, Anthropic states that Claude is built on HIPAA-ready infrastructure, with safety guardrails designed for healthcare. It pairs this with traceability: an answer can be followed back to where it came from, so the person relying on it can verify it before acting.

The claim about domain understanding covers three areas, which are medical coding, payer rules and clinical decisions. According to Anthropic, Claude understands the complexity of all three. It reviews an organization's records and policies and then shows where its answers came from. The company sums up the effect in one sentence: "Work that took days now takes minutes."

Data access comes through connectors, the links between Claude and outside data. Anthropic names four that Claude can connect to for healthcare work: the CMS Coverage Database, ICD-10, the NPI Registry and PubMed. It presents these healthcare connectors as putting "Coverage policies, coding systems, and clinical guidelines, all in one place."

The fourth claim concerns commitment over time. Anthropic says it is investing in healthcare for the long term, and it points to a dedicated healthcare team and an expanding network of data partners. The partners it gives as examples are Function, HealthEx, Apple Health and Android Health Connect.